**Beginner here. I assume the Auth0 plugin from the Claude marketplace only helps with the login step, and the rest of the auth flow is on me?**

No, login is one of four topics. The Auth0 plugin's listing in the Claude plugin marketplace says it "guides you through login, logout, sessions, and protected routes". Signing users out, handling their sessions and restricting routes are therefore covered alongside signing users in. The listing adds that this guidance uses current SDK patterns, where SDK means the Auth0 software development kit. The listing's verb is "guides", so it presents the plugin as walking a developer through login, logout, sessions and protected routes in an app that uses Auth0.